**Cowork admin controls for plugins and connectors (February 24, 2026)**

Anthropic's February 24, 2026 Cowork update expanded what admins could decide about the plugins available to their teams. The new controls were org-specific marketplaces, private GitHub repositories as plugin sources (in private beta at that time), per-user provisioning, and auto-install. Connectors, which link Claude to the tools a team already uses, were overhauled in the same update with an improved directory, streamlined admin controls, and easier management of which connectors are bundled into plugins.